`anthropic_beta_claude_tag_bundle_target` is the Terraform resource for a Bundle target, which attaches a Claude Tag Bundle to a channel or workspace (beta API, Claude Enterprise organizations only). The Bundle itself can't be created by any resource; claude.ai can create it. Four data sources read these objects:

- `anthropic_beta_claude_tag_bundle`: one Bundle
- `anthropic_beta_claude_tag_bundles`: your organization's Bundles
- `anthropic_beta_claude_tag_bundle_target`: one Bundle target
- `anthropic_beta_claude_tag_bundle_targets`: a Bundle's targets